A volunteer who has just taken charge of a neighborhood food drive has connected her AI assistant to her task workspace, and now she faces a blank chat box. She is unsure what to ask for first and would rather begin from something ready-made.

MeisterTask's listing in the Claude marketplace addresses this. It says MeisterTask offers template skills and pre-built workflows for the most common MeisterTask use cases, "from project kickoff to task breakdown," and presents them as a way to get started fast. Both named examples suit her situation: project kickoff for launching the food drive, and task breakdown for splitting a large job such as organizing collection points into smaller tasks. The listing offers these alongside the MeisterTask MCP server, which connects a MeisterTask workspace to an AI assistant that can act on it once authorized.